**Troubleshooting the Claude for Nonprofits fundraising skills in Claude Cowork**

**Claude keeps asking where our records are, even though we ran `/where-things-live`.**
That skill builds a map of where each kind of record is kept, and the other fundraising skills are built to check the map before asking you for a location. Repeated questions may mean the map was never saved. The skill needs memory turned on and a task that runs in the cloud. It will run without memory, but the map then isn't kept for later chats. Turn memory on and run it again. You need no documents for this, only a general sense of where your team keeps things.

**The sample from `/org-voice-guide` doesn't sound like us.**
Don't approve it yet. This skill writes a voice guide, a written description of your organization's style, and it saves the guide only after you confirm that its short sample sounds right. Read the sample out loud, tell Claude which part is off, and give feedback on it.

**Later drafts ignore our voice.**
Once the guide is finished, Claude offers to share it with your team and add it to your records map, which lets the other skills use your voice in future drafts. Check that the guide was saved and added to the map.

**Our grant report draft has text in brackets.**
This is expected. The `/grant-reporting` skill inserts a bracketed placeholder when the report needs a figure or an explanation that your documents don't contain. Supply the figure or write the explanation yourself. Claude also asks you about things the documents can't explain, such as why a result came in under its goal.